It is two in the morning, and Hana, the on-call engineer at a video streaming service, sees that traces from the Claude API have stopped appearing in her monitoring tool. She has the ID of the export target and wants to check three things quickly: how it is set up, whether it is switched on, and how the latest sends went.

One Claude API request covers all three. The export target is a telemetry destination, an OpenTelemetry destination registered for the organization, and it is retrieved by ID:

```
GET /v1/organizations/telemetry_destinations/{destination_id}
```

The response gives the destination's configuration, its state, and its most recent delivery results. The state tells Hana whether the destination is enabled or disabled, which decides whether it receives deliveries. She should read the delivery results knowing that their values can lag behind the latest deliveries.